**I want to write code for one of the MCP SDKs. How do I choose a task, and how soon will someone look at an issue I file?**

Look through the Model Context Protocol (MCP) SDK or tool repository for issues labeled `good first issue` or `help wanted`, or open a new issue of your own. Ask to be assigned if the repository's contributing guide requires that.

For work larger than a small bug fix, agree on the approach in the issue before writing any code, and open the pull request afterwards.

Response speed depends on the SDK. Each MCP SDK has a tier, shown in the SDK list, and that tier sets its issue triage times. Inspector and the reference servers take issues only.